**Design note: the boundary between adapter and renderer in hillclimb reports**

Two components produce a hillclimb eval report. An adapter reads a run directory and builds a state object in schema `hillclimb/v2`, and a renderer turns that state into `report.html`. The boundary between them is deliberately narrow: `adapter.load(path) -> dict` is the only contract, and the renderer has no opinion about the origin of the data it receives.

This makes the built-in directory layout, `.claude/hillclimb/<flow>/`, a convenience instead of a requirement. A team whose results are stored differently writes a function that reads them and returns a dict matching the schema, then hands it straight to `render.render(state)`. The script `build-report.mjs` makes the same call in one line.

Arithmetic sits on the renderer's side of the boundary. An adapter supplies per-row scores in `examples[].results`, and each aggregate in the UI is computed from those results at render time. Because totals come from the rows, a figure shown as `% (n/N)` cannot drift from the list beneath it, and that remains true when a reader narrows the view by split or by tag.

One opening exists for numbers that have no rows behind them. `variants[].metrics` acts as a fallback for a metric that never appears in any example's `scores`, for instance a `train_score` taken from `summary.json`. The fallback cannot override row data: once a metric shows up per row, the renderer ignores the per-variant `metrics` value for it. An adapter author who precomputes an average for a metric that is also scored per example will see the row-derived number in the report, not the precomputed one.